**Telling whether a GitHub account is already connected to Claude**

During setup of Claude Code's Code Review on claude.ai, the dialog that opens shows the state of the admin's GitHub connection. Landing directly on **Add a repository** means the account is connected and there is nothing to authorize. The other case is an account that still needs connecting: the admin picks the instance first if the organization runs GitHub Enterprise Server, clicks **Connect**, and authorizes Claude on GitHub. That happens in the dialog named **Connect GitHub**.